`setup.sh` is the participant launcher in Agent Battle, the Claude Managed Agents workshop in Anthropic's `anthropics/cwc-workshops` repository where an agent drives a local Minecraft bot. The script covers four things: dependencies, the Minecraft server, the bot and the relay that links the bot to the event server. It reads the event server URL and world seed from `.env.event` automatically. Participants without Claude Code can run it directly and troubleshoot it themselves:

```bash
./setup.sh
```